`IZoomVideoSDK`, the main interface of the Zoom Video SDK for Windows, offers eight further helper getters beyond audio, video, users, sharing, recording, chat and the command channel. The Zoom plugin's Windows API reference in anthropics/knowledge-work-plugins declares them as shown below. One of them has a method name that differs from its type name: `getRealTimeMediaStreamsHelper()` returns `IZoomVideoSDKRTMSHelper*`.

```cpp
virtual IZoomVideoSDKLiveStreamHelper* getLiveStreamHelper() = 0;
virtual IZoomVideoSDKIncomingLiveStreamHelper* getIncomingLiveStreamHelper() = 0;
virtual IZoomVideoSDKPhoneHelper* getPhoneHelper() = 0;
virtual IZoomVideoSDKLiveTranscriptionHelper* getLiveTranscriptionHelper() = 0;
virtual IZoomVideoSDKCRCHelper* getCRCHelper() = 0;
virtual IZoomVideoSDKWhiteboardHelper* getWhiteboardHelper() = 0;
virtual IZoomVideoSDKSubSessionHelper* getSubSessionHelper() = 0;
virtual IZoomVideoSDKRTMSHelper* getRealTimeMediaStreamsHelper() = 0;
```